# How to create a tunnel and work with its token and certificates in Go

Tunnels are a beta resource in the Anthropic Go SDK (anthropic-sdk-go), reached through `client.Beta.Tunnels` and represented by `anthropic.BetaTunnel`. A tunnel has a token (`anthropic.BetaTunnelToken`) and a collection of certificates (`anthropic.BetaTunnelCertificate`). In each step, `client` is an SDK client and the params variable is a value of the type given in the text.

**1. Create the tunnel.** Pass `anthropic.BetaTunnelNewParams` to `New`, which sends POST /v1/tunnels and returns `*anthropic.BetaTunnel`.

```go
tunnel, err := client.Beta.Tunnels.New(ctx, newParams)
```

**2. Look it up later.** `client.Beta.Tunnels.Get(ctx, tunnelID, query)` with `anthropic.BetaTunnelGetParams` reads GET /v1/tunnels/{tunnel_id} into a `*anthropic.BetaTunnel`. To see many tunnels, `client.Beta.Tunnels.List(ctx, params)` with `anthropic.BetaTunnelListParams` reads GET /v1/tunnels into `*pagination.PageCursor[anthropic.BetaTunnel]`.

**3. Reveal or rotate the token.** `RevealToken` takes `anthropic.BetaTunnelRevealTokenParams` and calls POST /v1/tunnels/{tunnel_id}/reveal_token. `RotateToken` takes `anthropic.BetaTunnelRotateTokenParams` and calls POST /v1/tunnels/{tunnel_id}/rotate_token. Both use POST, and both return `*anthropic.BetaTunnelToken`.

```go
token, err := client.Beta.Tunnels.RevealToken(ctx, tunnelID, revealParams)
rotated, err := client.Beta.Tunnels.RotateToken(ctx, tunnelID, rotateParams)
```

**4. Add a certificate.** `Certificates.New` takes the tunnel ID and `anthropic.BetaTunnelCertificateNewParams`, sends POST /v1/tunnels/{tunnel_id}/certificates, and returns `*anthropic.BetaTunnelCertificate`.

**5. Check the tunnel's certificates.** `Certificates.List` also takes the tunnel ID, along with `anthropic.BetaTunnelCertificateListParams`. It issues a GET on that same path and returns `*pagination.PageCursor[anthropic.BetaTunnelCertificate]`.

```go
cert, err := client.Beta.Tunnels.Certificates.New(ctx, tunnelID, certParams)
certs, err := client.Beta.Tunnels.Certificates.List(ctx, tunnelID, certListParams)
```